**Worked Example: Auditing Workflow Lock-In**

Consider a hypothetical founder whose startup has reached the Scale stage and who wants to know how hard the product is to leave. She follows the steps in Anthropic's "The Founder's Playbook: Building an AI-Native Startup."

She begins where the playbook says to begin, by asking Claude to map the current customer base by integration depth. For every customer segment, the map records the workflows built on top of the product and the integrations that segment depends on. Its purpose is to show where the product is sticking and where it needs to go deeper.

Next she narrows the view and asks Claude to help build a workflow integration audit for her top ten customers. Each customer gets four entries:

- the automations it has built
- the integrations it depends on
- the team workflows that run through the product
- her estimate of its switching cost

These entries track the playbook's explanation of lock-in. Customers who have run a product in daily operations for longer have automated on it, trained staff to use it, and connected it to data sources and other tools, and their prompts, workflows and standardized outputs have been shaped around it. For such a customer, the guide says, switching is a full-scale operational project and no longer a product decision.

With ten records complete, she asks Claude to identify patterns across the group. The playbook supplies two questions: which types of integration create the deepest lock-in for her specific product, and what she could build or enable to deepen integration for customers still at the surface.